**Worked example: a Sunday evening digest that grows into a publication**

Priya wants to read her company's week the way she reads a newspaper. With Slack, Google Drive and Gmail enabled in Claude's Settings > Connectors, she follows Claude Academy's example and requests a digest for October 14-20 with a British newspaper aesthetic. Her prompt bans gradients, shadows, rounded corners and bright colors. It asks for print-like typography with tight leading, standfirsts (short introductions beneath headlines), pull quotes with left borders, desk attributions and sourced charts using the Chart.js library.

In that example, Claude returns an interactive HTML artifact containing:

- a lead story with a three-tier headline structure and key metrics
- navigation across Briefing, Product, Customers, Company and Outlook
- a Chart.js bar chart of feature request trends, Q3 against Q4
- a line chart of customer feedback volume covering requests, positive feedback and issues
- article summaries showing desk attribution and read times
- metric cards for revenue closed, pipeline status and key numbers
- deal activity cards sorted into closed, pipeline and lost

Priya shares the artifact by link with Tom, who already has the Claude account that invited people need. Tom asks for more detail on each department. Priya asks Claude to update the artifact, telling it to search more channels and adding:

```
Turn this artifact into a complete online publication with clickable
sections and full articles. Give each department its own section with
more in-depth analysis, charts, pull quotes, and context.
```

This follow-up asks Claude to add pages and build a section for each department, so the digest mimics a full publication.